Sending a Claude API request without the client's key used to mean dropping `X-Api-Key`. After an SDK upgrade to API version `2026-10-21`, that no longer works, since the key goes out as a bearer value in a different header. Old forms such as Python's `extra_headers={"X-Api-Key": omit}` or Go's `option.WithHeaderDel("X-Api-Key")` must target `Authorization`. The replacements are `extra_headers={"Authorization": omit}` in Python, `option.WithHeaderDel("Authorization")` in Go, `extra_headers: {"authorization" => nil}` in Ruby, and `'extraHeaders' => ['Authorization' => null]` in PHP, where a middleware handles the client-wide case.